# How Get Connector Usage reports Chat and Cowork unified activity

Get Connector Usage (`GET /v1/organizations/analytics/connectors`) is an endpoint of the Claude API that reports how much an organization's members used each connector. It is open to organizations on a Claude Enterprise plan and needs an API key with the `read:analytics` scope.

Chat and Cowork unified is the mode that puts Cowork's features inside claude.ai chat. Connector use recorded while members had it turned on appears in a row's `chat_cowork_unified_metrics` object, which the response omits where the mode is not available. The object has two halves: `chat` covers chat conversations and `sessions` covers Cowork sessions. Neither half includes activity from outside the unified mode.

Each half holds one count that mirrors an ordinary metric:

| Unified field | Same measure as |
|---|---|
| `chat.distinct_conversation_connector_used_count` | `chat_metrics.distinct_conversation_connector_used_count` |
| `sessions.distinct_session_connector_used_count` | `cowork_metrics.distinct_session_connector_used_count` |

The first is the number of distinct conversations in which the connector was used, and the second is the number of distinct Cowork sessions in which it was used. In date-range mode (a request with `starting_date` and `ending_date`) both are approximate, with a typical error under 2%. Either one is null on an aggregated row where a distinct count cannot be computed.

The unified mode also has its own name in the product dimension. A request that sends `group_by[]=product` gets a `product` field on its rows, naming what produced the activity: `chat`, `claude_code`, `cowork`, `office_agent` or `chat_cowork_unified`. These five are the canonical Cost & Usage product names. Without that grouping, rows carry no `product` field.